# Annotated script: a scheduled Python job that empties the self-hosted work queue

Suppose a scheduler starts a short job every few minutes. The job should claim whatever work is waiting in a self-hosted Claude Managed Agents environment, launch a container for each session, and exit. The Python SDK's mid-level work poller, which yields claimed `work` items, fits this.

```python
async def sweep(client, environment_id, environment_key):
    async for work in client.beta.environments.work.poller(
        environment_id=environment_id,
        environment_key=environment_key,
        drain=True,
        block_ms=None,
        reclaim_older_than_ms=2000,
        auto_stop=False,
    ):
        if work.data.type != "session":
            continue
        env = {
            "ANTHROPIC_SESSION_ID": work.data.id,
            "ANTHROPIC_WORK_ID": work.id,
            "ANTHROPIC_ENVIRONMENT_ID": work.environment_id,
            "ANTHROPIC_WORK_SECRET": work.secret,
        }
        if "ANTHROPIC_BASE_URL" in os.environ:
            env["ANTHROPIC_BASE_URL"] = os.environ["ANTHROPIC_BASE_URL"]
        await launch_container(env)  # your own function
```

**Exit condition.** `drain=True` ends the loop when the queue is empty, which lets the job finish.

**Waiting.** `block_ms=None` polls without blocking. A job that should wait briefly would pass a number between 1 and 999.

**Recovery.** `reclaim_older_than_ms` picks up items still leased to a worker that died.

**Stop signal.** `auto_stop=False` suits this design because the container owns the stop call.

**Filter.** The `continue` is needed because this code dispatches containers itself. `handle_item`, the SDK method that services one claimed item, performs the same test internally, so a loop that calls it directly can omit the line.

**Variables.** The session ID comes from `work.data.id`, the work ID from `work.id`, and the environment ID from `work.environment_id`, while the base URL is simply forwarded. `env` holds `work.secret`, so it must never be logged or shared with another session's sandbox. The environment key is left out on purpose, as it gives access to every session.